"Respond to a leaked token", the procedure for Claude Enterprise MCP tunnels, is scoped to an exposure of setup tokens or of connect tokens, one kind only. Its final step, deploying new connect tokens, is done only when a connect token leaked. If the exposure could be wider, covering both kinds of token or anything else such as stored keys, a host, or an Owner's account, check the guidance on when to respond to a compromise before following these steps.